`oauth.enterpriseManaged` set to `true` in an MCP Inspector catalog entry makes the Inspector connect through the enterprise identity provider (IdP), a mode called EMA, instead of standard OAuth. Two fields apply only in this mode. `oauth.clientPrivateKey` is a PKCS#8 PEM or private JWK used for `private_key_jwt` client authentication at the resource authorization server, and it is kept in the secret store. `oauth.expectedIssuer` pins the resource authorization server that the client credentials belong to.